**Q: Where does the portfolio-rebalance-review skill put its results? Does it just answer in chat?**

A: It writes a markdown file first. In Step 6 (Output) of the portfolio-rebalance-review skill, part of Anthropic's Claude for Financial Advisors plugin for Claude Cowork, Claude is told to read `templates/drift-analysis.md` before writing anything and to keep that template's section headings and line labels as written. Everything the review produces goes into the markdown file. The file opens with the drift analysis, which compares the portfolio's allocation with its targets, laid out in the template's structure, and the template's Executive Summary sits at the very top. The chat reply then repeats that Executive Summary and leaves the tables in the file.